Order matters in the basic TypeScript loop that handles custom tools for Claude Managed Agents: the stream comes first, and the `user.message` goes out while it is live. Once both steps are done, the client consumes events one by one and dispatches on their type.

```typescript
const stream = await client.beta.sessions.events.stream(session.id); // step 1
await client.beta.sessions.events.send(session.id, { // step 2
  events: [{ type: "user.message", content: [{ type: "text", text: "..." }] }],
});
for await (const event of stream) { // step 3
  switch (event.type) { /* one case per event type */ }
}
```

The async iterable in step 3 is what the beta method `client.beta.sessions.events.stream` returns.